**Following one label: where `cma-server` goes in self-hosted Claude Managed Agents**

A self-hosted Claude Managed Agents server can put the label `cma-server` in a model call's request body, as `metadata.user_id`. Four routes show what happens to it.

*Route 1: straight to the Claude API.* The call has the label and a `User-Agent` header naming the server software and version. Neither identifies your deployment by itself; the label is identical on every server and reveals nothing about users or sessions. What identifies your organization here is the server's credential. Anthropic can use either marker to count usage of self-hosted Managed Agents.

*Route 2: through a proxy that removes `User-Agent`.* The server sets that header on all model calls and model-listing requests, and Anthropic can count from it where it arrives, such as on Claude API and Microsoft Foundry calls. With the header stripped, the label still allows counting once the call reaches Anthropic.

*Route 3: through a model gateway that accepts the Claude API's requests and forwards them to another provider.* The server sends the field, and it can travel onward with the call. This matters more if you set `inference.metadata.user_id`, which replaces the label with an identifier of your choice wherever the field is sent. That identifier can then reach the other provider.

*Route 4: to Amazon Bedrock.* The server omits `metadata.user_id` altogether. It does the same for Claude Models on Google Cloud (Google managed) and for a model gateway that takes another request format. On these routes there is no field for `inference.metadata.user_id` to fill.